Minutes Conversation Memory includes a native chat panel among the features in its Claude marketplace listing. The panel recalls meetings that policy has authorized. It supports token streaming, meaning replies arrive piece by piece as they are generated, and its search is read-only and bound by policy. The plugin itself records and transcribes meetings on the user's own machine.